Dmitri, a contractor, has been hired to restructure an old billing module for a client. He uses Claude Code and wants the reworked code to follow the client team's standards, which are kept on the Qodo platform.

The skill for this job is get-qodo-rules, one of the two core skills in the Qodo Skills plugin. It fetches a team's coding standards from the Qodo API and applies them during three kinds of task: code generation, refactoring and review. Refactoring means restructuring existing code, so Dmitri's work is covered, and so is any new code generated or reviewed along the way.

To start, he says `get qodo rules` or `load coding rules` before writing or modifying code. The rules come organized by severity as ERROR (mandatory), WARNING (recommended) and RECOMMENDATION (optional).